PDF support on Claude Platform depends on Claude's vision capabilities, meaning its ability to interpret images. Each page of a PDF is processed as an image. As a consequence, the limitations and considerations that hold for other vision tasks apply equally when Claude reads a PDF, and a developer should plan for them when working with documents.